Lower-latency responses in Claude Code are available at a higher cost per token through fast mode, a high-speed configuration offered for select Claude models only. How a user gets access depends on their plan. Those on consumption-based plans can use it on that plan, while subscription-plan users reach fast mode via usage credits. Supported models and prices appear in Anthropic's docs.